Which lines of an agent scaffold does the model actually follow? A developer working on a Claude app can answer this before editing anything by tallying, across existing transcripts, the evidence each line should leave behind. The tally needs one correction: matches that are merely the prompt's own static wording have to be taken out, or they pass for model activity. This procedure is the engagement census.